The Zoom Plugin, a Zoom developer plugin in the anthropics/knowledge-work-plugins repository, counts these among its primary capabilities. It chooses the right Zoom surface for a use case. It plans Zoom integrations across REST APIs, SDKs, webhooks, OAuth and MCP. It debugs Zoom integrations that are broken. It also provides deep product-specific reference material, which is stored under `skills/`.